A restaurant ordering agent writes tonight's specials into the description of its ordering tool. Tool names never change, yet each time a dish sells out, ongoing chats lose the model's prior reasoning.

The description text is what changed. On Claude API models with preserved thinking, such as Claude Haiku 5.5, a `thinking` block's `signature` records the `tools` along with the system prompt and earlier messages, and later requests must match. A live listing inside a description is a re-render. So is a refreshed token, a date or a version string.

Freeze every tool's description and schema text for the life of the conversation, store the array as sent, and replay it. News about the menu goes at the end of the transcript, appended after a user message:

```json
{"role": "system", "content": "The sea bass special is sold out (was available)."}
```